**How does Claude Code decide a plugin is gone?**

Tomás runs a plugin catalog for a game studio. In one push he renamed `formatter` to `code-formatter` and deleted another plugin outright. He has automatic cleanup switched on and worries that the renamed plugin will be wiped from his artists' machines along with the deleted one.

The cleanup comes from `"forceRemoveDeletedPlugins": true` in the marketplace's `marketplace.json`. Nothing happens until a user's copy of the marketplace has picked up the change. At the start of a session after that, Claude Code takes the plugins that user installed from the marketplace and checks them against two things: the entries in `plugins`, and the top-level `renames` map, which links former names to current ones. A plugin that is neither listed nor renamed counts as removed.

Tomás protects the formatter by recording the rename:

```json
"renames": { "formatter": "code-formatter" }
```

The deleted plugin appears in neither place, so Claude Code treats it as removed.